Inductive Bio's Claude marketplace listing says that ADMET predictions (absorption, distribution, metabolism, excretion, and toxicity) help scientists when they are surfaced directly in conversation. It names three activities: evaluating compounds, triaging ideas, and prioritizing which molecules to synthesize. Scientists can do all three, the listing says, without leaving their existing workflow.